**Lifetime table: three expiry settings for an EFS bucket on Amazon S3**

One number governs when Safety Case files and your team's responses expire in an Amazon S3 bucket used as customer-owned storage for Enterprise Frontier Safeguards (EFS, in beta). CloudFormation calls it `ReviewExpiryDays` and Terraform calls it `review_expiry_days`. It is counted in days, defaults to 2,555 (about 7 years), can go up to 9,999, and is the only value in the setup file that you can set yourself.

The table applies the rules to three settings.

| Setting | A Safety Case file or response expires after | It stays as an earlier version for | A summary expires after | The summary's earlier version stays for |
|---|---|---|---|---|
| 2,555 | 2,555 days | 2,555 more days | 28 days | at most 3 days |
| 180 | 180 days | 180 more days | 28 days | at most 3 days |
| 20 | 20 days | 20 more days | 20 days | at most 3 days |

The summary column changes only in the last row. A summary's 28-day limit applies when it comes sooner than your number, and 20 days is already shorter.

A low row carries a risk, since a file expires whether or not its review is complete. Ask your Anthropic account team before you choose a low number.

The earlier-version columns cover more than expiry. Replacing a file or deleting it also leaves an earlier version for the same period. When a file has to be gone at once, delete every version of it.